# Briefing for Supervising Professors: Controls in the `client-letter` Skill

**Subject:** the `client-letter` skill in the legal-clinic plugin of Anthropic's anthropics/claude-for-legal repository, which students use for routine client letters.

**Where you set the teaching approach.** The skill performs a pedagogy check by reading the supervisor guide for the relevant practice area:

```
~/.claude/plugins/config/claude-for-legal/legal-clinic/guides/<practice-area>.md
```

It looks there for `pedagogy_posture`, whose values are `guide`, `assist` and `teach`. Leaving a practice area without a guide, or writing a guide that omits the posture, results in `guide`.

**What `teach` gives you.** With this posture the skill tells Claude not to produce the letter. The student drafts it, and Claude responds with feedback and, when the student is stuck, leading questions. A model paragraph appears only after two attempts and covers only the section causing trouble. Claude is also told to keep track of what the student got right and wrong so that you can see progress.

**How to tell who wrote what.** Under every posture, the output must carry a line that begins "Pedagogy mode: [assist/guide/teach]". It says the mode was set by the supervisor's guide and describes what the student did compared with what the skill did.

**What still needs local checking.** A student practice rule is the jurisdiction's rule that can require disclosure language in letters a law student signs. According to the skill, some jurisdictions require specific forms, and most require the student to identify as a law student or certified legal intern and to identify the supervising attorney. Because the skill's templates close with a generic form, the sign-off has to be brought into line with your jurisdiction's rule before a letter is sent.